MCP Apps is an extension to the Model Context Protocol (MCP) that enables MCP servers to deliver interactive user interfaces to hosts, the applications that connect to those servers. The extension was proposed in SEP-1865, titled "MCP Apps - Interactive User Interfaces for MCP". That proposal was created on 2025-11-21, belongs to the Extensions Track, and holds Final status. It is structured as an MCP extension per SEP-1724.